**Troubleshooting Claude memory: missing switches, missing notices, and refused saves**

Memory lets the Claude apps save context from your chats for later conversations. These entries cover four situations that look like faults.

**"Memory" isn't in the "+" menu.** On Claude Mobile, use the latest version of the app and tap "More", because the switch may be there. If it is still missing on any platform, one of these applies: memory is already off for your account, it is off for your organization, your plan doesn't include it, or you are in an incognito chat. The option exists only to turn memory off for one chat, so it can't be used to turn memory on.

**The "Memory" switch on Claude Mobile won't move.** It locks when the first message is sent and stays visible so that you can check the chat's setting. To get a chat without memory, start a new chat, tap "+" next to the message box, turn off the switch, close the sheet, and then send your first message.

**"Include sensitive topics in memory" is on, but a sensitive topic wasn't saved.** The setting applies going forward only, so anything from before you turned it on isn't saved retroactively. The app version matters too. Claude shows a notice above the message box each time it saves a sensitive topic, but older versions of Claude for iOS or Android show no notice and Claude doesn't save the topic. Declining the notice or turning the setting off later makes Claude remove the sensitive items already in memory.

**Claude won't remember something even though you asked.** Certain information never goes into memory, including government ID numbers, criminal history, financial account numbers, and immigration status. Claude tells you when this is the reason it can't save something.